**Can I skip the fields I'm unsure about when requesting higher limits?**

*Claude Models on Google Cloud (Anthropic managed). My spreadsheet projects $8,432.75 a month, but my token figures are guesses, and one of my three models runs much hotter than the others.*

Nothing can stay blank in the Claude Console's Request higher limits form, but rough estimates are fine for the numbers. **Expected monthly spend** takes a whole number of US dollars, so enter 8433 or a rounder figure.

The **Input** and **Output** values under **Peak tokens per minute** apply to each model that you pick in **Which models?**. Enter the numbers that suit the two similar models, then give the busier model's numbers in **What are you building, and why do you need higher limits?**.